**Q: My browser isn't sending any `Mcp-Param-*` headers when I call a tool from the MCP Inspector's web client. So header mirroring doesn't work there, right?**

It works; the browser is simply not the one that sends them. On a modern (2026-07-28) connection, the Inspector itself mirrors arguments annotated with `x-mcp-header` (SEP-2243) into `Mcp-Param-*` request headers, and it does so in all three clients: web, CLI and TUI.

In the web client, the Inspector's Node backend issues the upstream request to your server, and that backend adds the headers. They reach the server even though the browser never sends them. The Inspector's own Network tab is the place to confirm it, since it highlights mirrored `Mcp-*` headers. Also check the Protocol Era setting, which defaults to `legacy`.